**Session deletion sets the lifetime of conversation history**

Deleting a session is what ends the retention of its conversation history in Claude Managed Agents (beta). Until you delete it, the session holds on to that history, including across idle periods between interactions. Sandbox state, meaning the filesystem, installed packages and files the agent made, follows a separate rule: it is preserved for just 30 days from the sandbox's creation.